**Q: Does Anthropic have something for sending Claude a big pile of requests when I don't need the answers right away?**

Yes. Anthropic introduced the Message Batches API on the Claude Platform on October 8, 2024. It processes large volumes of queries asynchronously, which means you submit the work and collect the results later, without waiting on each response in real time. The API costs less than standard API calls: Anthropic's announcement put the saving at 50%. It is meant for tasks that aren't time-sensitive, and Anthropic described it as a way to make processing those tasks more efficient and cost-effective.